Ingrid inherited a customer-support bot built on the Anthropic TypeScript Vertex SDK, pinned at 0.16.0. The previous owner wrapped the client in hand-written layers, and the bot streams responses in which tool arguments arrive as unfinished pieces of JSON. She wants to see what later releases offer in both areas before she rewrites anything.

Two releases from June 2026 are relevant. Version 0.17.0, on 2026-06-05, added client support for middleware, which is the feature to weigh against her home-made wrapper layers. Version 0.18.0, on 2026-06-18, changed streaming so that partial tool JSON input is parsed lazily, meaning that the parsing is deferred. An upgrade to 0.17.0 would bring only the middleware support. Ingrid chooses 0.18.0, the later of the two releases, so that she has both changes.